**Q: I tried reading `input.worktree_path` in my worktree creation hook and TypeScript complains. Don't create and remove get the same input in the Agent SDK?**

The two inputs differ. In the TypeScript Agent SDK, `WorktreeCreateHookInput` (`hook_event_name: "WorktreeCreate"`) declares a `name` string, whereas `WorktreeRemoveHookInput` (`hook_event_name: "WorktreeRemove"`) declares a `worktree_path` string. Use `name` in the create handler and `worktree_path` in the remove handler. If one function serves both events, narrow on `hook_event_name` first so the compiler knows which field exists.

```typescript
function label(input: WorktreeCreateHookInput | WorktreeRemoveHookInput): string {
  return input.hook_event_name === "WorktreeCreate"
    ? input.name
    : input.worktree_path;
}
```